**Briefing: Anthropic's January 2027 webinar on Claude in government departments**

**Event.** Anthropic listed a one-hour webinar called "Best Practices for Government: Expanding Claude Across Your Department" for January 20, 2027, from 3:00 to 4:00 PM GMT. The featured speakers were listed as James Lowe and Aidan Patrick, each a Member of Technical Staff at Anthropic, and Nini Mishra of Public Sector Customer Success at Anthropic.

**Audience.** The session is meant for government departments that can already reach Claude through their cloud provider and now want to bring it to their teams. The listing puts their question this way: "Where do you start?"

**Scope.** In Anthropic's description, the hour is a practical walkthrough of a clear path that begins with a first test and ends in a managed rollout. Two products are covered, Claude Code and Claude Desktop, on any of three platforms: Amazon Bedrock, Google Cloud's Agent Platform, or Microsoft Foundry.

**Setup work.** Model access, meaning the ability to use Claude through the cloud provider, is treated in the agenda as only part of what a department needs. Four further things have to be set up: a gateway, cost tracking, managed settings and device rollout.

**Managed Agents.** One agenda item concerns a different Anthropic product and names one cloud. It promised to explain how Claude Managed Agents can run in the AWS environment that a department already trusts.